**Q: I'm reading a Slack workspace with the Anthropic Terraform provider. How do I tell where its reply mode setting actually comes from?**

Look at `sources.reply_mode` on the `anthropic_beta_claude_tag_slack_workspace` data source, which describes a Slack workspace your organization has connected. The read-only `sources` attribute says, for each setting, which settings level supplied its value in `settings`. For `reply_mode`, it has six nested members, one per level:

- `default`
- `slack_channel`
- `slack_default`
- `slack_grid_channel`
- `slack_parent_channel`
- `slack_workspace`

With `include_inherited` set to `true`, `settings` holds what applies once the organization's Slack defaults are taken into account, and every member of `sources` names the level a value comes from. The provider is in public beta, so breaking changes are possible.